The platform team at a logistics company has a coding assistant that fixes bugs in Go services but has never been told to add tests. Their first idea is to create a second assistant with new instructions and swap the stored ID in every service.

With Claude Managed Agents (beta), an update to the existing agent fits better. An agent is the persistent object holding the model, system prompt and tools, and it is referenced by ID. In the Go SDK, `client.Beta.Agents.Update` takes that ID and a `BetaAgentUpdateParams` value, where `Version` holds the agent's version next to the field being changed:

```go
updatedAgent, err := client.Beta.Agents.Update(ctx, agent.ID, anthropic.BetaAgentUpdateParams{
    Version: anthropic.Int(agent.Version),
    System:  anthropic.String("You are a helpful coding agent. Always write tests."),
})
if err != nil {
    panic(err)
}
```

Here `System` is the new system prompt. Because the change alters the agent, the call produces a new version of it.